# Worked example: reproducing the Security posture summary line

The Security posture page reports how many of an organization's security controls passed and how many it counts. The matching Compliance API call, `GET /v1/compliance/organizations/{organization_id}/security_posture`, returns neither number. It has no score and no counts, overall or per group, so the client tallies the `controls` array itself.

Suppose a response holds these seven entries:

| `status` | `rating` |
| --- | --- |
| `passed` | `passed` |
| `failed_check_accepted_risk` | `passed` |
| `attested_accepted_risk` | `passed` |
| `failed` | `failed` |
| `not_attested` | `not_attested` |
| `attestation_not_enabled` | `not_attested` |
| `not_evaluated` | `descriptive` |

The passed number is every entry rated `passed`, which gives 3. The total takes entries rated `passed`, `failed`, or `not_attested` and drops any whose `status` is `attestation_not_enabled`, because the page labels those Descriptive. That gives 5. The `descriptive` entry belongs to neither figure, so the result is 3 of 5.

```python
# Python; body is the parsed JSON response
controls = body["controls"]
passed = sum(c["rating"] == "passed" for c in controls)
total = sum(
    c["rating"] in ("passed", "failed", "not_attested")
    and c["status"] != "attestation_not_enabled"
    for c in controls
)
```

Two of the three passes exist because someone accepted a risk. The `not_evaluated` entry is a control that could not be read, and its `descriptive` rating conceals that. The `failed` entry might be a control attested as Failed (`control_failed`), or an automatic control whose check fails while a Completed attestation is in effect. In the second case the page shows Passed and would count one more pass.

For a breakdown, `section` is the only grouping field. A tally by `section` is valid, but the page groups by product, and those groups cannot be rebuilt from the response.